Memory stores and Dreams are the Claude Managed Agents features for keeping information and reorganizing it. A memory store is a collection of text documents, and because the agent both reads and writes them, information carries across sessions. Dreams is a job that works on such a store. It reads the memory store along with transcripts of past sessions, and its output is a new memory store with the content reorganized.